The default 5-minute prompt cache suits two opposite traffic shapes on any Claude model. One is turns that arrive seconds apart: without pauses, Anthropic measured it at about 19% below the 1-hour setting on Claude Sonnet 5.5 and about 15% to 18% below on Claude Opus 5.5. The other is frequent long absences, where about 60% or more of the pauses over 5 minutes also pass an hour. Such a gap expires either duration, and the 1-hour setting then pays its higher write price to store the prefix again.